`ANTHROPIC_PROFILE` is an optional environment variable that names a configuration profile for the Anthropic SDK to load. The SDK reads `<config_dir>/configs/<name>.json`, where `<config_dir>` is its configuration directory. This variable outranks the Workload Identity Federation environment variables in credential resolution. A missing profile is treated as a failure: the SDK reports an error and does not move on to the next credential source.

```bash
export ANTHROPIC_PROFILE="staging-profile"
# loads <config_dir>/configs/staging-profile.json
```